A teaching assistant setting up a question-answering bot for a course's Slack workspace holds two different tokens and isn't sure which goes where. He wants one ordered list of steps and somewhere to look when things break.

In the Slack × Claude Managed Agents quickstart from anthropics/claude-quickstarts, that material lives in `skill.md`. The file holds the ordered setup checklist, a debugging table and the known gotchas:

- scope vs event-subscription
- `xoxb` vs `xapp`
- workspace-scoped webhooks
- retrieve-then-filter

The quickstart's CLAUDE.md tells Claude to read `./skill.md` and walk the user through it step by step. The README shows how to start that walkthrough:

```bash
cd managed-agents/slack
bun install
claude "walk me through setting this up"
```

Order matters here: Slack verifies the Request URL the moment it is saved, so the server has to be running first.